A gateway restart in the openshell-policy quickstart (Anthropic's claude-quickstarts repository) interrupts every Claude Managed Agents session on the host. OpenShell's Docker driver stops every sandbox when the gateway shuts down, and worker connections run through the gateway. Because the log buffer is in memory, the restart also leaves an audit gap for every sandbox the audit collector held a cursor for, running or not. `shrink`, which turns observed use into a policy diff, then refuses on every profile for a full window. The architecture document suggests that `shrink` could ignore gaps on sandboxes that had no worker at the time.